**Our harness edits an earlier turn maybe once per session. Will dropped thinking hurt us as much as it did in Anthropic's Claude Fable 5.2 test?**

Anthropic's test covered the worst case, and yours is far from it. Earlier thinking was dropped on every single turn, and Claude Fable 5.2 thought through the work again and used more output tokens. The size of the increase depends on how often your harness edits earlier turns, so that result doesn't carry over directly to an occasional edit.

Blocks get dropped by default on the Message Batches API, and on the Messages API when you set the beta `thinking.block_binding.prefix_mismatch_behavior` to `"drop_block"` (`thinking-binding-controls-2026-08-01` header). Compare output tokens on your own tasks to learn your real overhead before relying on that setting.